**"Eligibility list version" doesn't offer the version I checked against**

*I matched a customer against our copy of the EFS eligibility list and went to record it in the Claude Console. The control is there, but my version isn't in it. A colleague says she once couldn't find the control at all. Same problem?*

These are two cases with separate fixes for platforms that offer Enterprise Frontier Safeguards (EFS).

In your case, the version you matched against is missing under **Eligibility list version**. First match the customer against the newest eligibility list.

In your colleague's case, the **Eligibility list version** control itself is missing. The Console then can't record a list match, so a customer found on the list is marked as eligible with the API.